**Voyage AI platform keys and the move to Atlas**

A Voyage AI platform key is an API key obtained from the Voyage AI platform, as distinct from a model API key created in MongoDB Atlas. Holders of such a key have a documented migration path to the Atlas Embedding and Reranking API, the HTTP API that serves Voyage AI embeddings. The instructions are in the MongoDB documentation at `https://www.mongodb.com/docs/voyageai/tutorials/migrate-to-atlas/`. Voyage AI is the third-party provider covered in Claude Platform's embeddings guide.